**Describing the Study Product in the NIH-FDA Clinical Trial Protocol Template**

The clinical-trial-protocol skill in Anthropic's anthropics/healthcare GitHub repository includes a protocol template for Phase 2 and 3 trials that are funded by the National Institutes of Health and conducted under an FDA Investigational New Drug (IND) or Investigational Device Exemption (IDE) application. The template calls the drug, biologic or device under test the "study intervention." Three subsections under 6.2 describe it physically, and each applies equally to the control product.

Section 6.2.2 covers formulation, appearance, packaging and labeling as supplied, and it should name the manufacturer of both products. Writers can usually take this material from the Investigator's Brochure (IB), the package insert or the device labeling.

Storage and stability belong in Section 6.2.3, where protection from light, temperature and humidity are the template's examples. Studies that use multi-dose vials add information on stability and expiration time after initial use, such as after the seal is broken.

Section 6.2.4 turns to preparation, whether study staff, participants or both perform it. Instructions for thawing, diluting, mixing and reconstitution go in the subsection itself, as appropriate, or in a manual of procedures (MOP) or standard operating procedure (SOP). Device protocols include any relevant assembly or use instructions here.

Appearance comes up again in Section 6.3, on randomization and blinding, which asks writers to describe their efforts to make the study intervention and the control or placebo as indistinguishable as possible. That section also asks for any measures used to prevent unblinding by laboratory measurements, for plans to manage and report inadvertent unblinding, and, when some investigators stay unblinded (to adjust medication, for instance), for an explanation of how the other investigators are shielded.